CLAUDE.md is the file in which you record the conventions Claude has learned about a project in Claude Code. With those conventions written there, every session starts with that context instead of Claude relearning it. A correction you keep repeating can become a rule in the file with a prompt such as:

```text
you keep using default exports when this project uses named exports. add a rule to CLAUDE.md so this stops happening
```